**What the advisor model reads, and what it may miss**

The advisor tool (Claude Platform, beta) hands its advisor model a transcript from the executor, the model that is working on the task. Included are your system prompt, the tool definitions, earlier turns, earlier tool results, and whatever text the executor has written so far in the current turn. Thinking blocks are a different matter: don't rely on the advisor seeing them. When a plan exists only in the executor's thinking, it might not reach the advisor.